**How to turn on the gateway and telemetry additions in Claude Code 2.1.283**

Claude Code 2.1.283 added several features for people who run a gateway or collect telemetry. The steps below are independent of one another.

**1. Let an LLM gateway group requests by prompt.** The release added `x-claude-code-prompt-id` to the gateway hint headers. With it, an LLM gateway can group the requests that serve one user prompt. The hint headers are opt-in, so set this environment variable:

```bash
export CLAUDE_CODE_GATEWAY_HINT_HEADERS=1
```

**2. Capture more tool output in OpenTelemetry.** The `tool.output` span event now includes the outputs of MCP tools, WebFetch and WebSearch. This applies when `OTEL_LOG_TOOL_CONTENT=1` is set:

```bash
export OTEL_LOG_TOOL_CONTENT=1
```

**3. Load test a Claude apps gateway deployment.** Add the opt-in `load_test_mode` block to the Claude apps gateway config. In this mode the gateway builds and signs each request but does not send it upstream, and clients get a canned reply. Because nothing goes upstream, the replies seen during the test are not model responses.

**4. Connect the Claude apps gateway to Mantle.** An upstream provider is the service to which the gateway sends requests. Version 2.1.283 added one named `mantle`, which is for Amazon Bedrock's Mantle endpoint.

Steps 1 and 2 are controlled by environment variables, while steps 3 and 4 are features of the Claude apps gateway itself.